# Worked Example: Predicting Prefix Check Results on the Claude API

A research assistant holds a conversation with Claude Fable 5.2, a model with preserved thinking. The first message includes a report sent by URL, and the reply contains a thinking block. The block's `signature` holds a fingerprint of its prefix, meaning `system`, `tools`, and the messages before it. The prefix check, named the conversation check in the API reference, tests later requests against that record. Consider four follow-ups.

**1. The app forks the conversation for a second user.** The content before the block is identical, so the check passes. Only content is examined, not users, IDs, or sessions.

**2. The app sends an unrelated request, then resumes.** This passes too. Each block is measured against its own signature, and the request sent just before is irrelevant.

**3. The report at the URL is revised, and the message text stays the same.** For a file sent by URL, the comparison uses what the API fetched, so the prefix has changed. With `prefix_mismatch_behavior` unset on a non-batch request, Claude Fable 5.2 returns a 400 error stating that the block `is bound to a different conversation`. An MCP tool list on the Claude API is also compared by what the API fetched.

**4. A separate conversation runs on Claude Opus 5, and its system prompt is edited.** No prefix check takes place. Two conditions must both hold for the check to apply: a model with preserved thinking produced the block, and the request goes to such a model. On the Claude API, Claude Opus 5 doesn't run the check, and the check doesn't extend to blocks that Claude Opus 5 produced.